Kwame's platform team runs a central gateway that holds the AWS credentials and signs requests on the way out. Developers' laptops have no AWS login, so he was about to hand out credentials just to get Claude Code running.

Claude Code on Claude Platform on AWS, the Anthropic-operated Claude API with AWS authentication, has a setting for gateways that sign requests themselves. With `CLAUDE_CODE_SKIP_ANTHROPIC_AWS_AUTH=1`, Claude Code sends unsigned requests, and the gateway adds the SigV4 headers (the AWS request signature) before forwarding to AWS.

```bash
export CLAUDE_CODE_USE_ANTHROPIC_AWS=1
export CLAUDE_CODE_SKIP_ANTHROPIC_AWS_AUTH=1
export ANTHROPIC_AWS_WORKSPACE_ID=wrkspc_01ABCDEFGHIJKLMN
export ANTHROPIC_AWS_BASE_URL=https://anthropic-proxy.example.com
```

`ANTHROPIC_AWS_BASE_URL` holds the gateway's address, and the workspace ID is still set. If the gateway requires its own token from clients, that token goes in `ANTHROPIC_AUTH_TOKEN`. Running `/status` afterwards shows the configured auth-skip setting.